**Hi! I've got Claude Haiku 5.5 working as a subagent on a mix of trivial lookups and trickier analysis. Is there some dial for how hard it thinks on each one?**

Yes, the `effort` parameter is that dial. Claude Haiku 5.5 uses adaptive thinking, which is on by default and lets the model work out when to think and how much. You steer the depth of that thinking with `effort`.

When you leave it unset on the Claude API, Claude Haiku 5.5 runs at `medium`. For your mixed workload, you can choose an effort level that suits each kind of task. Keep speed in mind as you tune: actual latency depends on thinking effort, along with prompt length and output length.